**Our tutoring app's students go quiet for 20 minutes, then reply. We keep getting cache misses with Claude. Is there a setting for this?**

Your gap falls in the one range where the 1-hour prompt cache TTL (time-to-live) earns back its 2× write price: 5 to 60 minutes between the starts of requests that share a prefix. The default 5-minute entry has expired by the time the student answers.

```json
"cache_control": {"type": "ephemeral", "ttl": "1h"}
```

Agentic side-tasks or generations that run past 5 minutes between reads belong in the same range.

Check your model first, though. On Claude Fable 5.2, Claude Fable 5.1 and their Mythos counterparts, it is usually cheaper even in this window to stay on the 5-minute TTL and send a keep-alive: the previous request, repeated with `max_tokens: 0` shortly before expiry.